**Q: I'm mapping a new system into the claude-for-manufacturing consolidated dataset. What columns does every row need, whatever the tab?**

Eight columns appear on every entity tab of the consolidated dataset, the workbook that the `data-consolidate` skill emits. Five are required: `site`, `source_system`, `source_ref`, `as_of` and `join_status`. Three are marked "degrades" in the contract and can be null: `mismatch_class`, `contradicted_by` and `integrity_flags`. Take care with `as_of`. It is a timestamp with a zone, such as `2026-09-08T06:10:00-04:00`, and it records when the source system recorded the data, not when the data was read. The `source_ref` column holds the file and row, or the connector record ID.